# Stateless and threaded requests to the Claude Messages API, side by side

A client of the Claude Messages API can carry a conversation in two ways. The stateless way sends everything on each call. A message thread (beta) asks the API to hold the conversation on the server for a short time, so that later calls carry only what is new.

| Aspect | Stateless request | Threaded request after the first turn |
| --- | --- | --- |
| Endpoint | `POST /v1/messages` | `POST /v1/messages`, with a `thread` field added |
| Thread beta header | Not used | `message-threads-2026-08-12`, on every request of the thread |
| Messages uploaded | The whole conversation | Only those added since the previous response |
| Work repeated each turn | The full history is uploaded, validated and tokenized again | The request stays small |
| Time to first token in a growing conversation | The baseline | Lower and steadier |
| Claude's last reply | Sent back as part of the history | Never resent |
| Response | A message | The same kind of message |
| Pricing and rate limits | Standard | Unchanged |
| Prompt caching | You choose the breakpoints | You still choose the breakpoints |

Two rows cause most of the surprises. The first concerns Claude's last reply. The thread already contains it, so a follow-up (continue) request that opens with that reply returns an error. Such a request usually opens with a `user` message: the person's next turn, or the `tool_result` blocks that answer the `tool_use` in the previous response.

The second concerns caching. Server-side storage of a conversation is separate from prompt caching, and turning on a thread caches nothing. Some caching limits also differ inside a thread.

The right-hand column is meant for long multi-turn loops, such as an extended chat or an agent that calls tools many times.